When nothing in a clinical note answers a requested variable, the variable still gets an entry: an explicit null that states why it is empty, rather than a guess. The entry looks like this:

```json
{"name": "...", "value": null, "null_reason": "not_mentioned"}
```

That shape is what Anthropic's clinical-note-extract skill (anthropics/healthcare on GitHub) prescribes in Step 2 for a schema variable whose scan of the note turns up no candidate text at all.